The tier check in the HubSpot Campaign Staging Reference, part of the canva-creator skill in Anthropic's small-business plugin, applies when Claude is unsure whether the user has HubSpot Marketing Hub Professional. Claude is told to make this call and check the `subscriptionType` on the account:

```
GET /crm/v3/objects/companies?limit=1
```

If the API returns a 403 on social endpoints, Claude is to say: "HubSpot campaign staging requires Marketing Hub Professional. Your current plan doesn't include it. I can export a scheduling CSV instead — would that work?"